# True or False: Five Claims About Claude Fable 5

**1. "`claude-fable-5` is the ID everywhere."**
False. That string works on the Claude API, Microsoft Foundry, Claude Platform on AWS, and both the Google managed and Anthropic managed versions of Claude Models on Google Cloud. Amazon Bedrock uses `anthropic.claude-fable-5`, and Amazon Bedrock (bedrock-runtime) uses `global.anthropic.claude-fable-5`.

**2. "A prompt cache read is 10% of the input price on every Claude model."**
False. The 10% rate holds for Claude Fable 5 and for other models outside two groups. Reads cost 5% of base input on Claude Opus 5.6, Opus 5.5, Sonnet 5.6 and Sonnet 5.5. They cost 2.5% on Claude Fable 5.2, Fable 5.1, Mythos 5.2 and Mythos 5.1.

**3. "A million tokens always holds about 750,000 words."**
False. Models before the current tokenizer fit about 750k words. With the current tokenizer, introduced alongside Claude Opus 4.7, the same million tokens covers roughly 555k words or 2.5M Unicode characters.

**4. "A request that a classifier refuses on Claude Fable 5 can be retried on a different Claude model."**
True. The `fallbacks` parameter is how an application handles classifier refusals by retrying on another Claude model.

**5. "Any developer can swap in Claude Mythos 5, since it matches Claude Fable 5."**
False. The two models do share specifications and pricing. Claude Mythos 5, however, is a separate offering for defensive cybersecurity workflows, and access is limited to organizations that Anthropic has verified through programs such as the Cyber Verification Program.